**A tool added mid-conversation on Claude Opus 5.6**

An agent running on Claude Opus 5.6 registers a new tool halfway through a session, then resends a history that contains `thinking` blocks from earlier turns. The Claude API rejects the request with status 400:

```
messages.N.content.M: Invalid `signature` in `thinking` block. The block is bound to a different conversation. Remove the block, or set `thinking.block_binding.prefix_mismatch_behavior` to "drop_block".
```

A rewritten system prompt or a modified earlier message leads to this error just as a changed tool list does. The mechanism behind it is called the preserved thinking check, or history-editing check.